An agent deployment on the Claude API platform can be created, updated, archived, deleted, paused, resumed or run on demand, and each of those seven events has its own activity type in the compliance activity feed. In that order, the types are `platform_agent_deployment_created`, `platform_agent_deployment_updated`, `platform_agent_deployment_archived`, `platform_agent_deployment_deleted`, `platform_agent_deployment_paused`, `platform_agent_deployment_unpaused` and `platform_agent_deployment_run_triggered`. All seven share the prefix `platform_agent_deployment_`. The feed that returns them is the paginated list at `GET /v1/compliance/activities`.